Sentence-sized citable pieces come from two of the three document types that Claude API citations accept. One is PDF, where text extraction by the API comes before the sentence split. The other is plain text, which is cut into sentences without any work from the developer. If the pieces have to remain exactly as the application prepared them, with the API adding no further splitting, the type to use is custom content.